**Sanity check: Claude.ai for new layouts and learning, Claude Code for fixing an existing codebase?**

That matches what Anthropic's article "Build responsive web layouts" (October 10, 2025) recommends. Claude.ai, the browser-based interface, is its choice for quick prototyping, learning responsive patterns and generating boilerplate without any setup. A developer describes a layout, such as a three-column card grid that stacks on mobile, and receives complete HTML and CSS with viewport configuration and media queries.

Claude Code, the command-line tool, is its choice for refactoring, when responsive issues span multiple stylesheets or the whole application. There it scans the stylesheets, identifies viewport-specific problems and implements targeted fixes directly in the files.